Volunteers maintaining an open-source mapping library review every change through pull requests, except the instructions for their Claude release-notes bot, which one contributor set up by hand. They want the bot's definition in the repository like everything else.

Claude Managed Agents (beta) supports this through the `ant` CLI. The agent, a persisted config of model, system prompt, tools, MCP servers and skills, is defined as a version-controlled file and synced with:

```
ant apply
```

The command records the agent's ID in `claude-lock.json`. On each release, the bot's job loads that ID and calls `sessions.create()` to start a session, which is one run of the agent; it never creates an agent itself.

Later changes must go through the file as well, followed by another `ant apply`. An update made outside the files makes the next `ant apply` refuse to run.